**Subagents and flagged requests in Claude Code**

A subagent that Claude starts with the Agent tool, whether built-in or custom, never pauses to ask when a safety classifier flags its request. If a fallback model is available, the result depends on **Switch models when a message is flagged** in `/config`:

* **Switch automatically**, or no choice yet: the request can re-run on the fallback model, and your session's model is unchanged.
* **Ask each time**: the subagent can fail with `Agent terminated early due to an API error` and the refusal message.

With no fallback model available, that same failure can occur under either choice.